# Troubleshooting per-session containers in Managed Agents self-hosted environments

These entries apply when a self-hosted Managed Agents environment starts one container per session, with a worker inside that executes the agent's tools.

## The worker's error asks for the environment key

**Do not** respond by adding `ANTHROPIC_ENVIRONMENT_KEY` to the container. That key reaches every session in the environment, whereas the container serves just one. The worker is built to run on the per-session work secret by itself, so check two things.

*The version.* Compare what is installed in the container with these minimums:

| Tool | Minimum version |
|---|---|
| `ant` CLI | 1.32.0 |
| Python SDK | 1.5.0 |
| TypeScript SDK | 0.125.0 |
| Go SDK | 1.72.0 |

*The secret.* Verify that `ANTHROPIC_WORK_SECRET` holds the work item's `work.secret`, without printing it to a log.

## `ANTHROPIC_WORK_SECRET` is unset under `--on-work`

This is expected. `ant beta:worker poll --on-work` leaves the variable unset for the script it spawns. The script receives the work item as JSON on stdin, so read the secret there and pass it on to the container:

```bash
export ANTHROPIC_WORK_SECRET="$(jq -r '.secret // empty')"
```

## The session has memory stores, but the worker does not mount them

Look at the container's entrypoint. The `ant` CLI worker does not mount memory stores, and neither do the C#, Java, PHP, Ruby or Rust SDKs. Switch to a worker from the Python, TypeScript or Go SDK and service the item with `handle_item()`, `handleItem()` or `HandleItem()`. That worker also needs the work secret, because sessions with memory stores fail at claim time when the secret is not passed through.